"Agent (once) → Session (every run)" names the required pattern in Claude Managed Agents (beta), Anthropic's hosted surface for server-managed stateful agents. The first half means that you create each agent a single time and afterward reference it by ID. The second half means that every run has its session. Configuration follows the same split: `model`, `system`, and `tools` live on the agent and never on the session. The flow is mandatory rather than a recommendation.